A CI job, a server process, or a cluster workload can call the Claude API using short-lived tokens, provided that its environment vouches for it. The vouching comes from an identity provider, which gives the workload a signed token, often called an OIDC token, that says what it is. Kubernetes, Google Cloud, AWS, and GitHub Actions all supply one. The Claude API authentication method built on these tokens is Workload Identity Federation, abbreviated WIF.